**Is a bootstrap script worth it when only an AI agent will run it? Feels like overkill to me.**

For a Claude task spread over multiple context windows, it is worth having. Encourage Claude to create a setup script, for example `init.sh`, that gracefully starts the servers and runs the test suites and linters. The payoff arrives when Claude continues from a fresh context window: the script prevents repeated work, because those steps are already captured in one place.

You don't have to write it yourself. The first context window is meant for setting up the framework, so ask for the script there, alongside the tests. A possible instruction:

```text
Create init.sh to start the servers gracefully and run the test suites and linters.
```